The switch on a server's card in MCP Inspector version 2 starts the MCP (Model Context Protocol) server being tested. It takes the place of the "Connect" button that version 1 used for the same job. The MCP Inspector is the browser-based testing tool in the Python MCP SDK, and `mcp dev` now opens version 2, which needs Node.js 22.19 or later.